**Q: I'm writing a consumer for OpenShell sandbox logs. I can just read the network verdicts out of the `fields` map, since it's documented as structured data, right?**

Not on OpenShell 0.1.2, according to the openshell-policy project in anthropics/claude-quickstarts. It called `WatchSandbox` and `GetSandboxLogs` for a sandbox with network activity and found `fields` empty on every line, although the map is documented as "structured key-value fields from the tracing event".

OCSF events, OpenShell's audit records, arrived as `SandboxLogLine`s with `level: "OCSF"` and only shorthand text in `message`, for example:

```
NET:OPEN [INFO] ALLOWED /usr/bin/curl(0) -> example.com:443 [policy:r engine:opa]
```

The project expected the event's structured data in `fields` or in a dedicated field.